A per-server MCP permission override in the TypeScript Agent SDK cannot grant a server's tools more than the session already permits. The reason is that Claude Code consults the override only when the session is skipping per-action prompts, in `bypassPermissions` mode or `auto` mode, and disregards it under every other session mode. If an override appears to do nothing, check the session's current mode first. This rule governs the `Query` method `setMcpPermissionModeOverride(serverName, mode)`, available in streaming input mode from SDK v0.3.187.